**The `self-hosted-2026-12-01` beta**

`self-hosted-2026-12-01` is an additional beta value that four read routes under `/cma-server/` require in self-hosted Claude Managed Agents 0.20.0:

- `sessions/{id}/sandbox`
- `sessions/{id}/egress`
- `environments/{id}/sandbox_options`
- `admin/model_requests/{message_id}`

Without it, these reads return a `400` error. Add the value to the `anthropic-beta` header of each such request, and keep it out of your client's defaults:

```
anthropic-beta: self-hosted-2026-12-01
```

Keep any beta values that the request already sends. Deployments on 0.17.0 or earlier add this one after the upgrade.